The **Resume** button sits on the page of an agent that risk detection has paused automatically in self-hosted Claude Managed Agents. An administrator is the one who clicks it. Two limits apply. The sandboxes that ended with the pause are not restored, and the resume gives no lasting exemption, since the next risk detection check can pause the same agent again.